**Adapting Claude Enterprise MCP tunnel commands to your install**

Before copying a command for a Claude Enterprise MCP tunnel, an operator needs to know which directory, file and name it assumes. Unless a particular step states something different, Docker Compose commands assume the deployment directory of the install, and Helm commands assume `values.yaml` for the values and `mcp-tunnel` for the name. A tunnel installed under a different name needs a substitution everywhere: put its own install name in place of `mcp-tunnel` throughout the steps and commands.